**"Open with" menu entry for Claude**

The "Open with" menu on macOS and Windows gained a Claude entry in Claude Desktop v1.44121.1, dated 2026-09-02. The entry was added for common work files, including spreadsheets, PDFs, Word and PowerPoint documents, text files, and images. Windows support came with a condition on the install type: it covered Microsoft Store and MSIX installs. This was a General change in that release.